`CreateTaskResult` is the response that a Model Context Protocol (MCP) server returns immediately when it chooses, by its own logic, to represent a `tools/call` request as a task. It comes from SEP-2663, the Tasks Extension proposal created 2026-04-27, which is Final and superseded as an authority by the current specification. The result is marked `"resultType": "task"` and carries `taskId`, `status`, `createdAt`, `lastUpdatedAt`, `ttlMs` and `pollIntervalMs`:

```json
{
  "resultType": "task",
  "taskId": "786512e2-9e0d-44bd-8f29-789f320fe840",
  "status": "working",
  "createdAt": "2025-11-25T10:30:00Z",
  "lastUpdatedAt": "2025-11-25T10:50:00Z",
  "ttlMs": 3600000,
  "pollIntervalMs": 5000
}
```